A junior security analyst hears that alert sorting is being automated and asks what her job would look like afterward. Anthropic's case study on Doppel, the social engineering defense company that builds with Claude, describes what happened to analysts there. Alerts across Doppel's platform are triaged without an analyst, which frees the analysts for work that needs human judgment. Instead of moving alerts through queues, they do three kinds of work. They label the hard cases that become evals, the tests used to score detection. They run investigations and red-team exercises, in which defenders play the attacker. They also write threat intelligence reports for customers. The labeling feeds back into the automation, because proposed detection changes must hold up against the evals.